# Test Plan for a Zoom OAuth SaaS Integration

"Building a SaaS App with Zoom OAuth Integration", a guide in the partner-built Zoom plugin in Anthropic's knowledge-work-plugins repository, closes its implementation advice with a testing checklist of six items:

1. User authorization flow works
2. Tokens stored encrypted in database
3. Tokens auto-refresh before expiration
4. Meetings created successfully via API
5. Deauthorization webhook handled
6. Refresh token expiration handled

The first and last items share a route, so they are worth examining together.

**Item 1, authorization.** In the guide's example the flow starts at `/connect-zoom`. That route generates a state value and saves it in the session as `req.session.oauthState`. It then redirects the browser to `https://zoom.us/oauth/authorize`, and the URL should carry `response_type=code`, `client_id`, `redirect_uri` and `state`.

**Item 6, an expired refresh token.** A refresh token is the credential that the app uses to obtain new tokens once the access token has expired, and it can expire too. The guide identifies error code 4735 during a refresh as the sign that this has happened, and it handles the error by prompting re-authorization:

```javascript
try {
  await refreshToken(user.zoom_refresh_token);
} catch (error) {
  if (error.code === 4735) {
    // Refresh token expired - prompt re-authorization
    res.redirect('/connect-zoom');
  }
}
```

The redirect leads back to the route tested under item 1, so recovery from error 4735 depends on a working authorization flow. For token problems the guide refers to `oauth/troubleshooting/token-issues.md`.